Annual reports, franchise taxes, Statements of Information and biennial filings follow different schedules for each entity in each state, and the cost of a missed deadline differs too. One answer is deliberately lightweight: a single YAML file recording what is due, when, and for which entity. Ownership of the file stays with the user, Claude changes it on command, and an export is made when someone else needs to see it. That is the design of entity-compliance, a skill in Anthropic's corporate-legal plugin.